While testing a modified morning report, a systems integrator sends new content straight to an existing page's address, and the call is refused. The Claude for Manufacturing plugin's `live-dashboard.md` explains the likely cause: "A publish without the read is refused." Updating an existing live dashboard, either the Operations Command Center or the Quality Register in the Claude artifact store, takes two calls in order. The skill first calls the `Artifact` action `read` with the dashboard's URL. It then publishes with the same `url`, which updates the page in place. The URL normally comes from the `## Dashboards` block on the Open work page, where the plugin keeps one line per dashboard. Her fix is to add the `read` before the publish.